Code inside a sandbox run by the Anthropic Sandbox Runtime can write to the carriers that convey which invocation a violation belongs to. A violation can thus arrive labelled with a value that none of the current process's invocations ever registered. The runtime still reports such a value, but sanitizes it first and trims it to 100 characters, the same length that applies to every attribution key.